The last part of the complete parsing example in Anthropic's plugin-settings skill (plugin-dev toolkit for Claude Code) logs the loaded settings to stderr and then branches on the `mode` value, with the sample modes `strict`, `standard` and `lenient` each marking a level of validation:

```bash
echo "Configuration loaded: mode=$MODE, max_size=$MAX_SIZE" >&2

case "$MODE" in
  strict)
    # Strict validation
    ;;
  standard)
    # Standard validation
    ;;
  lenient)
    # Lenient validation
    ;;
esac
```